`allow` and `block` are the two action types of a Claude Tag domain entry, a Bundle rule for Claude's network requests to named hosts. Moving an existing entry from one type to the other, in either direction, requires more fields in the update request than a change to what the entry matches. An edit to its methods, by comparison, can contain that one list and nothing else. This applies to the Claude Tag API, which is in beta and available to Claude Enterprise organizations only.